# Distinctions that the `aia-generation` skill keeps apart

The `aia-generation` skill in Anthropic's claude-for-legal repository (AI Governance plugin) drafts AI impact assessments (AIAs). Its classification step tells Claude to keep several pairs of things separate.

**Provider and deployer.** A company whose profile sets `AI role` to `Both` is a provider (builder) and also a deployer. Section 6 of its assessment must then carry a table for each regime in this shape:

| Obligation | As provider | As deployer |
|---|---|---|
| [specific obligation, pinpoint cite] | [what applies / does not apply / with what carve-outs] | [what applies / does not apply / with what carve-outs] |

The skill's reasoning is that most regimes place materially different obligations on the two roles, so one undifferentiated list misses obligations and conflates risks.

**Duties independent of tier and duties tied to building a model.** AI-interaction disclosure, labeling of AI-generated content and notice to people subject to automated decisions are checked regardless of risk tier. Technical documentation, training data transparency, copyright compliance and systemic-risk testing are checked when the company provides a general-purpose or foundation model.

**AIA and FRIA.** A fundamental-rights impact assessment (FRIA) is a distinct deliverable. The skill states that EU AI Act Art. 27 requires it of certain deployers of high-risk AI systems, namely public bodies, private entities providing public services, and certain creditworthiness and insurance-risk-assessment use cases. When a FRIA or an equivalent is required, it is flagged separately in the recommendation and conditions.

**AIA and conformity assessment.** A high-risk or equivalent classification is flagged with the specific provision and regime cited. The assessment notes that it documents internal review and does not replace any formal conformity assessment the regime requires, and it recommends external legal review before deployment in the affected jurisdiction.